**Checks to run when a plugin won't upload**

Before retrying a failed plugin upload as a Claude Team or Enterprise owner, confirm that the file is a valid ZIP and no larger than 200 MB. Next, count the plugins in the target marketplace, because one that already holds 1000 accepts no more until unused ones are removed. If all of that is in order, the plugin may have been flagged as containing malicious content, which applies only when the organization has turned on skill and plugin scanning.